**Q: Our org manages its own encryption keys for Claude. Does that rule out the Claude Science desktop app? If not, what falls under the key?**

It doesn't rule it out. Organizations that use customer-managed encryption keys (CMEK) can turn on Claude Science, and the content Anthropic stores from the app is encrypted under your key. That includes:

- model-call logs of members' conversations with Claude
- skills that members publish
- session transcripts, for Enterprise organizations with the Compliance API enabled

Work that members send to their own SSH hosts, Modal account, or scientific model endpoints bypasses Anthropic and isn't under your key. Access to the standalone app ended on December 16, 2026 (January 8, 2027 for Enterprise).